`CitationPageLocation` describes a citation of a PDF document in the Claude API C# SDK. `CitedText` holds the passage being cited, while `StartPageNumber` and `EndPageNumber` give its position in pages. It is one variant of the `TextCitation` union found in `TextBlock.Citations`, so a type pattern on `.Value` selects it.

```csharp
switch (citation.Value)
{
    case CitationPageLocation p:
        Console.WriteLine($"{p.CitedText} (pages {p.StartPageNumber}-{p.EndPageNumber})");
        break;
}
```